**Recovering from a rejected MCP credential where `/mcp` isn't available**

An error that tells you to `run /mcp to reconnect` can't be followed literally in Cowork, because that command doesn't exist there. Cowork sessions on your machine in the Claude Desktop app showed that ending before Claude Code v2.1.302. Whichever ending appears, repair the credential the message names: make sure the `headersHelper` script returns one the MCP server accepts, or change `Authorization` under `headers` in the server's configuration. Then begin a new Cowork task or chat. From v2.1.302, the messages end with `then start a new task or chat`.